**Claude Code says a model is "temporarily unavailable, so auto mode cannot determine the safety" of my command. Did it decide my command is dangerous?**

It didn't reach a decision at all. Auto mode in Claude Code relies on a model, the classifier, to classify actions before approving them automatically. The message looks like this:

```text
<model> is temporarily unavailable, so auto mode cannot determine the safety of <tool> right now. Wait a moment and then try this action again.
```

It means that classifier model was unavailable and couldn't produce a verdict, so auto mode held back from approving the action on its own. The `<model>` placeholder names the classifier model and `<tool>` names the tool Claude tried to use.